An assistant principal walking through a fourth-grade classroom sees neat drawings with every part named and asks how to tell whether they show any new learning. The science reference of Anthropic's `k12-lesson-plan-creation` skill sets a test for grades 3–5. Student models must be mechanistic: they show how and why something happens, not just label what is there. In the five-minute Model Update phase, students add to or revise their model to include the day's new understanding, considering what changed and what the model now shows that it did not before. The rule is stated directly: "A labeled diagram that could have been drawn before the lesson is not a model revision." Drawings that only name parts would not meet this non-negotiable.